The `user.tool_confirmation` round-trip in Claude Managed Agents runs inside the stream loop: each tool-use event with `evaluated_permission === 'ask'` gets an allow or deny reply. In TypeScript:

```ts
for await (const event of stream) {
  if (
    (event.type === 'agent.tool_use' || event.type === 'agent.mcp_tool_use' || event.type === 'agent.custom_tool_use') &&
    event.evaluated_permission === 'ask'
  ) {
    await client.beta.sessions.events.send(session.id, {
      events: [{
        type: 'user.tool_confirmation',
        tool_use_id: event.id,
        result: (await approve(event)) ? 'allow' : 'deny',
      }],
    })
  }
}
```

You write `approve()` yourself. It can ask a person or apply your own rule, and it should deny when unattended.